**The Our World in Data plugin for Claude ships just a single skill, correct? What's it called?**

Correct. Under "What's included", the Claude marketplace listing for the Our World in Data plugin shows one item, a skill named `owid`. That one skill covers everything the plugin describes. It searches the charts, explorers and articles published by Our World in Data, and it fetches the data and metadata underlying them. It also embeds charts and cites the original sources. No separate skills are listed for search, data retrieval, embedding or citation, so `owid` is the only name to look for in this plugin.